A cost calculator for a résumé-feedback service compares keeping Claude Sonnet 5.6 inference in the United States with letting it run anywhere. Its author added a surcharge to output tokens only and left the input and caching rows untouched.

That understates the cost. On Claude 4.6 and later models, US-only inference is billed at 1.1x the standard rate in every token category: input tokens, output tokens, cache writes, and cache reads. Global routing, `inference_geo: "global"`, stays at standard pricing. The choice is made per request, shown here with the Python SDK:

```python
client = anthropic.Anthropic()

response = client.messages.create(
    model="claude-sonnet-5-6",
    max_tokens=1024,
    inference_geo="us",
    messages=[{"role": "user", "content": "Suggest edits to this résumé summary."}],
)
print(response.usage.inference_geo)
```

The calculator should multiply all four rows by 1.1 in its US column. The `usage.inference_geo` field reports where each request actually ran.